**Detecting that a message thread has hit its compaction trigger**

*Q: What does the response look like when a Claude message thread with `compact_20260112` reaches the threshold? I'm writing the handler.*

A: The API writes the summary and stops. You get a `compaction` block with `stop_reason` set to `"compaction"`, and other blocks may accompany it, such as those from server tools. Inspect the block's `content`: `null` means no summary exists, so don't start a new thread from it. In that case `stop_reason` can be `"refusal"` if safeguards blocked the summary, so search for the block and don't test `stop_reason` alone. Neither this response nor the request's messages are stored, and continuing from the response's `id` returns a 404 error. This is beta behavior (`message-threads-2026-08-12`, `compact-2026-01-12`) on the Claude API, Claude Platform on AWS, and Claude in Microsoft Foundry.